`"type": "cloud"` in an environment's `config` selects a cloud environment in Claude Managed Agents (beta), meaning an Anthropic-managed cloud sandbox. The environment is the resource that defines the sandbox where an agent runs. The alternative to a cloud environment is a self-hosted sandbox, which runs tools on your own infrastructure. This Python SDK example creates the cloud kind.

```python
environment = client.beta.environments.create(
    name="cloud-env",
    config={
        "type": "cloud",
        "networking": {"type": "limited", "allow_package_managers": True},
    },
)
```